A bicycle-shop repair helper launched without prompt caching. Its developer now wants to cache the long service manual in conversations already under way, and perhaps to remove the markers again later, but suspects that touching old content counts as rewriting history.

It does not. Preserved thinking on the Claude API verifies each replayed `thinking` block with a prefix check, which compares the conversation before that block with what the block's `signature` recorded. `cache_control` markers, the prompt-cache breakpoints, are invisible to that check. They can be added, moved or removed anywhere, and earlier thinking stays valid.

The developer can therefore attach `cache_control` to the manual in live sessions, leaving its text as it was. When two captured requests are diffed to find why thinking was dropped, marker differences belong in a "checked, fine" line.